A bike-share operator had Claude categorize a month of repair notes as one bulk job. The status now says the work has ended, yet the developer's Go program holds only the job's ID and needs to walk through the answers and save each one.

For a batch created with the Claude Message Batches API, the Anthropic Go SDK delivers results through `ResultsStreaming`, which returns a stream to iterate over:

```go
stream := client.Messages.Batches.ResultsStreaming(ctx, batch.ID, anthropic.MessageBatchResultsParams{})
defer stream.Close()
for stream.Next() {
    result := stream.Current()
    fmt.Println(result.CustomID)
}
if err := stream.Err(); err != nil {
    log.Fatal(err)
}
```

The call takes an empty `MessageBatchResultsParams{}` after the batch ID. `defer stream.Close()` closes the stream when the function returns, `Next()` advances, and `Current()` returns the result at hand. Errors are checked with `stream.Err()` after the loop. Because order is arbitrary, `result.CustomID` tells the program which repair note a result belongs to.